**Q: Anthropic Terraform provider: can I list only the Workspaces tied to certain user profiles? Limits?**

Yes. Set `user_profile_ids` on the `anthropic_beta_workspaces` data source. It returns only the Workspaces that have one of the given user profiles attached, and user profile IDs take the form `uprof_...`.

```hcl
data "anthropic_beta_workspaces" "by_profile" {
  user_profile_ids = ["uprof_..."] # replace with real IDs
}
```

Three rules apply. The list can hold at most 10 IDs. An empty list matches nothing, so passing `[]` yields no Workspaces. And the pagination parameter `before_id` isn't accepted together with this filter, which means paging goes forward with `after_id`.